Walking through a Claude API list by hand takes two operations: checking whether more results remain and loading them. In the Anthropic TypeScript SDK, the page object returned by a list method supplies both. Declare the variable with `let` so that each newly loaded page can replace the previous one. The check is `hasNextPage()`, and the awaited fetch is `getNextPage()`.

```typescript
let page = await client.messages.batches.list({ limit: 20 });
for (const messageBatch of page.data) {
  console.log(messageBatch);
}

while (page.hasNextPage()) {
  page = await page.getNextPage();
  // ...
}
```